Something went wrong partway through an agent run, and the final message doesn't say what. Claude Managed Agents (beta) doesn't leave such problems only in the agent's text: the session reports errors as events, so its event history is a place to search. The session viewer in the Claude Console, open to Developers and Admins, lets you filter the transcript's events and copy or download them as JSON. The type to look for is `session.error`.